A baker keeps running out of flour without warning and wants to track stock. She needs to know how far an AI builder will take her: only a first version, or also the fixes and planning that come after?

According to Anthropic's case study on the Base44 platform, Claude helps Base44 users in five ways. It converts descriptions into functional applications, so "build me an inventory tracker for my bakery" becomes a working app with proper data models and user flows. It produces polished, intuitive interfaces. It helps users refine and debug apps through natural conversation. It writes modular code that properly uses hooks, context and providers, which are ways of organizing app code. It also handles meta-tasks, such as writing product requirements and breaking down complex features.

The baker could therefore start with one sentence, describe problems as she finds them, and get help planning a larger feature.